**Q: I'm pretty new to this and honestly not sure how to phrase things. What would a normal question to the Kepler plugin in Claude look like?**

Plain language works as a model for the phrasing. Kepler's listing in the Claude marketplace offers this sample question: "compare AAPL and MSFT gross margins over the last 4 quarters." It names two companies by ticker, one metric (gross margins) and a time window (the last 4 quarters). The listing says Kepler responds to questions like this with verified figures, each traced to its source document, page and line item. A second example in the same listing, "build a 3-statement model for NVDA," shows the other kind of request, where you ask for a model and receive a downloadable Excel workbook.